A ski resort's snow report comes from a program installed on the operations office's machine, and the resort wants an agent to call it each morning. The developer had planned to store the login in a vault.

In Claude Managed Agents, a vault `environment_variable` credential is the first thing to check for cloud environments, but four situations call for a host-side custom tool instead:

- The agent runs in a self-hosted sandbox, where these credentials are not yet supported.
- The client rejects the vault's placeholder value through local format validation.
- The secret must never leave your infrastructure.
- The call needs host-side binaries.

The resort's case is the fourth. The developer declares a custom tool on the agent. When an allowed `agent.custom_tool_use` event arrives, the orchestrator (the process reading the session's event stream) runs the program with its own credentials and sends back `user.custom_tool_result`.